**I'm new to this. When I archive a Managed Agents agent, do I pass its name, like "My First Agent"?**

No, you pass its ID. The beta Archive Agent endpoint of the Claude API, `POST /v1/agents/{agent_id}/archive`, takes exactly one path parameter, `agent_id`. It is a string and holds the unique identifier of the agent that you want archived. An agent object has both a `name` field (for example `My First Agent`) and an `id` field (for example `agent_011CZkYpogX7uDKUyvBTophP`), and the identifier is the value that belongs in the URL. With that sample ID, the path would be:

```
/v1/agents/agent_011CZkYpogX7uDKUyvBTophP/archive
```